Two colleagues are writing the test script for an obituary-drafting service sold to funeral homes. The app isn't live yet. Their script for connecting a paying customer reads "sign in, pick the organization, approve," and they want to know whether a step is missing.

One is. With Linked billing on Claude Platform, a customer approves your OAuth app so that Claude API requests can be billed to the customer's Claude organization. Until the app is live, the person who approves must also set a spend cap for the app, on top of selecting the organization and approving.

The script should name the right person too. Before the app is live, only people on its **Test users** list can link it, and the test user needs the Admin or Billing role in the test customer's organization. Linked billing belongs to the Claude Platform OAuth beta, so its behavior can change.